**"Monday operating pack": inferring versus asking**

"Monday operating pack" is a sample weekly report spec (a saved report definition) in the reference of the report-builder skill, from Anthropic's Small Business plugin. It starts from an example request: "Every Monday: sales by location vs last year, AR aging, labor percent." AR stands for accounts receivable. The sample shows what can be inferred and what must be asked. Metric, grouping and comparison come straight from the owner's sentence, while only the labor denominator and the AR grouping need a clarifying question.